**Interactive mode in Claude Code Action v1.0**

Interactive mode is what Claude Code Action v1.0 runs in when the workflow has no `prompt` input but @claude is mentioned. It waits for @claude mentions, responds to them, and creates tracking comments that show progress. The action picks the mode automatically, so a step needs no `mode` input:

```yaml
- uses: anthropics/claude-code-action@v1
  with:
    anthropic_api_key: ${{ secrets.ANTHROPIC_API_KEY }}
```

When neither a `prompt` nor an @claude mention is present, no action is taken.